**Who owns which safeguard in a browser toolset deployment**

Anthropic's Python and TypeScript SDKs include a beta browser toolset. The SDK enforces the policies you pass it, while the driver (your code that operates the browser) and the deployment handle the rest. This breakdown assigns the download and network safeguards.

**The SDK, through the file policy.** It decides whether a download's `path` is included in the state report. Two things must be true: `expose_download_paths` (TypeScript: `exposeDownloadPaths`) is set to true, and the file is located in the configured download directory. If either is missing, the path is left out.

**The driver author.** When reporting a `download_failed` state change, the driver fills `error` with a constant phrase. Passing along an exception's message risks exposing the file path or the URL.

**Whoever provisions the filesystem.** The download directory is created in advance with mode `0700` and mounted with `noexec,nosuid,nodev`. No other tool available to Claude, such as a shell or file tool, should have access to it.

**Whoever provisions the network.** The container's network enforces an egress policy that:

- blocks link-local and private ranges in both IPv4 and IPv6, which covers the cloud metadata address `169.254.169.254`;
- permits outbound connections solely to hosts the task requires, resolving those hostnames when the container starts if the rules are written against IP addresses;
- permits DNS traffic only to the container's own resolver.

**A human.** Downloaded files stay unread and unexecuted until a person decides otherwise. That applies both to bringing a file's contents into the conversation and to running it.